**Otter.ai in the Claude marketplace**

Otter.ai runs a meeting intelligence platform, and its entry in the Claude marketplace appears under the tagline "Unlock your meeting intelligence". The product behind that entry is Otter's MCP Server, which integrates with the Otter.ai platform. The integration lets users do three things with their meeting material: search meeting transcripts, retrieve conversation records and extract insights.

These capabilities can be sorted into two groups. The first group concerns locating a meeting, and the server supports three ways of doing so:

- by date
- by participants
- by topics

The second group concerns what can be opened for a meeting. The server gives access to three kinds of content:

- full transcripts
- summaries
- action items

A user who remembers only who attended a discussion therefore still has a way to find it. The same holds for a user who recalls only the subject or only the day.

Otter's MCP Server offers three tools, named `get_user_info`, `search` and `fetch`. The marketplace listing gives these names without a separate description of each tool, and it describes the capabilities for the server as a whole. The listing also carries an "Add to Claude" link, which opens in a new tab.